**Q: My test compares the create response against what I sent, and it fails on keys I never set. What do unset fields look like on a new Claude Managed Agents agent?**

They are present but empty. For an agent created in Claude Managed Agents (beta, header `managed-agents-2026-04-01`) with only a name, model, system prompt and the pre-built toolset, the response includes this excerpt:

```json
{
  "description": null,
  "tools": [
    {
      "type": "agent_toolset_20260401",
      "default_config": {
        "permission_policy": { "type": "always_allow" }
      }
    }
  ],
  "skills": [],
  "mcp_servers": [],
  "multiagent": null,
  "metadata": {},
  "archived_at": null
}
```

Three fields are `null` (`description`, `multiagent`, `archived_at`), two are empty lists (`skills`, `mcp_servers`), and `metadata` is an empty object. The toolset entry also gains a `default_config`, showing the `always_allow` permission policy that applies unless you configure one. Some behavior differs on Amazon Bedrock.